An ended Security posture attestation in claude.ai is still a stored one. The attestation records an organization's standing on a security control, and Anthropic keeps its fields and its comment, the saved written answer, after it reaches its end date or ends automatically. Both parts are also kept once the organization's custom conversation retention period has passed. Storage continues until someone clears the attestation or Anthropic deletes the data along with the organization.